# Worked example: escalating a travel app from the on-device model to Claude

A Swift travel app writes short packing reminders with Apple's on-device model through the Foundation Models framework. That model suits the job: it is quick, private, works offline, and is sized for lightweight tasks. A new itinerary planner calls for frontier reasoning, one of the reasons to escalate to Claude, along with larger context and server-side tools like web search and code execution.

**Step 1: swap the model.** The team adds Claude for Foundation Models, a beta package for the OS 27 betas. The session type is unchanged, and only `model:` differs. Below, `auth` is the app's credential setting.

```swift
let claude = ClaudeLanguageModel(name: .opus5_5, auth: auth)
let session = LanguageModelSession(model: claude)
let response = try await session.respond(to: "Plan a 4-day trip to Buenos Aires.")
```

The `.opus5_5` constant is a `ClaudeModel` that already declares the right capabilities. Such a declaration spans sampling parameters, effort levels, adaptive thinking, structured output and image input. The package consults it when choosing request fields, since a rejected field is a hard error.

**Step 2: raise effort once.** For an unusually complex trip, the team wants more than high, where the framework's named reasoning levels end. That one request passes the custom reasoning level `.custom("xhigh")`, which maps straight to the Claude effort of that name. `.custom("max")` maps in the same way.

**Step 3: try an ID with no constant.** The package won't infer capabilities for an unknown ID, by design, so the team spells them out. The ID shown is a placeholder:

```swift
let model = ClaudeModel(
  id: "claude-experimental-x",
  capabilities: .init(samplingParams: false, effortLevels: [.low, .high])
)
ClaudeLanguageModel(name: model, auth: auth)
```